**Once I've loaded documents into a Claude project, I'm done, right? Set it and forget it?**

Not quite. The knowledge base of a Claude project, meaning the documents you upload for Claude to reference in that project's chats, needs periodic review and updating. Outdated documents can lead to outdated responses. If a product launch project still holds an old version of the specs, for example, Claude's drafts may reflect those old specs. Check the files from time to time and bring them up to date. You'll find the knowledge base on the right side of the project's main page, under "Context" or "Files," where "Add" or "+" lets you add content.